PCB Checker for KiCad is a plugin listed in the Claude marketplace on claude.com. Its job is to check a KiCad PCB (printed circuit board) or schematic before the circuit board is ordered. The listing opens with the line "Check a KiCad PCB or schematic before you order the circuit board," and it offers an "Add to Claude" link.